The what-did-we-say component of Meeting Memory by Grain, a Claude marketplace plugin, answers from the Grain meeting record and cites evidence for its answers. The plugin's listing gives several kinds of question it is meant for. These include what was said or decided and why, whether someone actually said or agreed to something, and what keeps coming up.